**`get_weather`: a simple Claude API tool definition**

`get_weather` is an example of a user-defined tool for the `tools` parameter. It expects an input object with a mandatory `location` string and an optional `unit` string, which must be `celsius` or `fahrenheit`.

```json
{
  "name": "get_weather",
  "description": "Get the current weather in a given location",
  "input_schema": {
    "type": "object",
    "properties": {
      "location": {
        "type": "string",
        "description": "The city and state, e.g. San Francisco, CA"
      },
      "unit": {
        "type": "string",
        "enum": ["celsius", "fahrenheit"],
        "description": "The unit of temperature, either 'celsius' or 'fahrenheit'"
      }
    },
    "required": ["location"]
  }
}
```

Only `location` appears in `required`.